A car-wash chain shows its managers one row per customer comment, with columns for the type of comment, how sure the label is, a few keywords and the customer's mood. The developer's first sketch has a pipeline of four steps, one for each column, and code to stitch the answers together.

One request is enough with structured outputs, the Claude Platform feature that makes Claude's response follow a JSON schema sent with the request. A schema can hold several classification attributes, and they come back together in one JSON response that matches it. The feedback classification example, written for the Python SDK with `claude-opus-5-6`, asks for a category, a confidence score, tags and a sentiment:

```python
from pydantic import BaseModel


class Classification(BaseModel):
    category: str
    confidence: float
    tags: list[str]
    sentiment: str
```

Each field of the response fills one column of the manager's row.